**Plausibility bands in Claude for Law School Clinics**

Claude for Law School Clinics is the legal-clinic plugin in Anthropic's claude-for-legal GitHub repository. It serves clinics where law students, supervised by clinical professors, provide free legal services. One of its reference files, `legal-clinic/references/plausibility-bands/CA.md`, lists rough plausibility ranges for California and federal legal deadlines. The federal table is always loaded alongside the bands for any state.

A plausibility band is an approximate span of time, counted from a triggering event such as service of a complaint, within which a given deadline would normally fall. The bands come into play when a student records a date through the `/legal-clinic:deadlines --add` flow. If the due date the student entered lies outside the range, the flow flags it for re-check. The skill does not compute deadlines. Its job is narrower: catching gross arithmetic errors in work the student has already done.

The file has a fixed layout. Each row covers one deadline type that the clinic sees regularly. The typical range in that row is a plausibility window, not a holding. A Notes column cites the governing rule so that the student has something to recompute against.

Two cautions limit how far the file can be trusted. First, every citation carries the marker `[model knowledge — verify]` unless the supervisor has replaced it with a source retrieved through a connector or provided by a user. Second, local rules must always be confirmed, because the file is a plausibility check and not a substitute for the court's own rule.